**Q: Isn't Claude's hosted browser just ClaudeBot under a new name?**

No, they are different things. ClaudeBot belongs to Anthropic's robots, a group of crawlers and fetchers that also includes Claude-User and Claude-SearchBot. Agentic browser use is a separate category: some Claude products, including Claude Duet, drive a real browser hosted by Anthropic to complete a task at a user's direction. That browser identifies itself with its own token, `Claude-Agent`, added to the browser's User-Agent header. For crawlers and fetchers, Anthropic has a separate Help Center article titled "Does Anthropic crawl data from the web, and how can site owners block the crawler?"